**Tool calls that are present but must not execute**

Finding a tool call in a Claude response isn't sufficient reason to execute it. In a turn that uses the Resumable Messages beta, a response lacking an `available` token needs its stop reason checked beforehand. This Python uses the parsed JSON of such a response:

```python
reason = response["stop_reason"]
skip_tools = reason in ("refusal", "schema_enforcement_failed")
discard_response = reason == "schema_enforcement_failed"
```

Both values block execution. Only the second, which seldom occurs, comes with the further instruction to throw the response away: `schema_enforcement_failed`.